A tinkerer's board has no battery, and he wonders what to send so that the Claude app can still show its vitals. The Claude desktop app polls `{"cmd":"status"}` every couple of seconds to populate the stats panel of the Hardware Buddy window. Under the Hardware Buddy BLE Protocol, a device replies like this:

```json
{
  "ack": "status",
  "ok": true,
  "data": {
    "name": "Clawd",
    "sec": true,
    "bat": { "pct": 87, "mV": 4012, "mA": -120, "usb": true },
    "sys": { "up": 8412, "heap": 84200 },
    "stats": { "appr": 42, "deny": 3, "vel": 8, "nap": 12, "lvl": 5 }
  }
}
```

Fields that a device doesn't have can be omitted, so he leaves out `bat` and sends the rest. If he adds a battery later, the sign matters: a negative `bat.mA`, like the `-120` above, means charging.